**What will I find in Anthropic's Python SDK 1.x upgrade guide?**

*I have to estimate the move off 0.x for sprint planning. Is the guide a vague overview, or does it show what to change in code?*

It shows code. The guide for upgrading the Anthropic Python SDK from 0.x to 1.x is `MIGRATION.md` in the `anthropic-sdk-python` repository:

`https://github.com/anthropics/anthropic-sdk-python/blob/main/MIGRATION.md`

It gives you three things for your estimate:

1. The breaking changes, with before/after code.
2. The new minimum Python version.
3. The command that performs the upgrade.

Compare the "before" snippets with your codebase to count the places that need edits, and check the minimum Python version against the interpreter that your project runs on.